**First week as an admin, and several rows in claude.ai Security posture say "Not attested." Did a check find something wrong with them?**

No check ran on those rows. Not attested (`not_attested`) is the result for a manual control that has no attestation in effect. A manual control is one that a person has to decide, because Anthropic cannot read the setting. An attestation is that person's recorded statement of how the organization stands on the control.

So the result tells you that a statement is missing, either because nobody has made one or because an earlier one has ended. It differs from `failed`, which means that a control misses its recommended value or was attested as Failed. Someone who is allowed to attest makes the statement on the Security posture page.